**Questions and answers: uploads and retries in the Anthropic Ruby SDK**

*If a request runs out of time, does my code see the failure at once?*

Not by default. The SDK retries requests that time out, up to two times unless `max_retries` says otherwise. The exception for a timeout is `Anthropic::Errors::APITimeoutError`.

*Can the way I pass a file switch retries off?*

Yes. An upload parameter accepts a raw `IO` descriptor, but using one disables retries. The library has no way to tell whether the descriptor belongs to a file or to a pipe, and a pipe cannot be rewound to send the data again.

*What else can `file:` take?*

`anthropic.files.upload` accepts a `Pathname`, a `StringIO`, or the raw contents, such as the string that `File.read` returns. A `Pathname` suits two needs, separately or together: sending the file name, and keeping a large file from being paged into memory.

```ruby
require "pathname"
anthropic = Anthropic::Client.new

file_metadata = anthropic.files.upload(file: Pathname("/path/to/file"))
puts(file_metadata.id)
```

The call returns file metadata, and `id` is read from it as shown.

*I already hold the contents. How do I choose the name and content type myself?*

Wrap the contents in `Anthropic::FilePart` and hand that object to `file:`. It lets you control the file name, the content type, or both.

```ruby
file = Anthropic::FilePart.new(
  File.read("/path/to/file"),
  filename: "/path/to/file",
  content_type: "..."
)
file_metadata = anthropic.files.upload(file: file)
```

The `"..."` is a placeholder for the content type of your file.